**A key pasted into the wrong chat**

Sofia, a team lead, notices that a colleague pasted the proxy credential for their Claude Code environment into a busy chat channel. She knows the routine swap keeps the old key alive until the new one is tested, and she wonders whether to follow it.

A possibly leaked key for Claude Code's self-hosted Agent Proxy is revoked first. Sofia revokes the Agent Proxy key in **Organization settings > Cloud environments**. Until a new key is in place, requests through the proxy can fail and runners can exit.

She then puts the new key in place. On a VM she restarts the proxy, because the old key was already revoked. She checks that the `API:` line of `claude self-hosted-agent-proxy doctor` passes and that `/readyz` settles on `200`. Last, she rotates the saved credentials that apply to sessions in the key's environment.